**Side by side: `bedrock` and `vertex` for self-hosted Claude Managed Agents**

Suppose a research agent needs to search the web, read pages and respond quickly, and the server's `inference.provider` (the service that answers its model calls) must be either `bedrock` or `vertex`. The two differ on web search and on fast mode.

| Feature | `bedrock` | `vertex` |
| --- | --- | --- |
| `web_search` | Not supported | Supported once web tools are on |
| `web_fetch` | Not supported | Not supported |
| Fast mode | Off by default, can be enabled per model | Not available |
| Async tools | Available, except in AWS GovCloud | Available |
| Custom, MCP and worker-run tools | Available | Available |

*Web tools.* `vertex` covers searching but not fetching, and `bedrock` covers neither. Both tools together require `anthropic`, `foundry`, or a `gateway` in the `anthropic-messages` format.

*Fast mode.* On `bedrock`, set `fast_supported` to `true` in a model's entry if the provider serves that model in fast mode. Gateways in a format other than `anthropic-messages` work the same way. `vertex` offers no such route.

*Async tools.* Both providers support them, along with `anthropic` and `foundry`. Sessions created in AWS GovCloud, or through `gateway`, should omit `async_tools` (Java and PHP: `asyncTools`; C# and Go: `AsyncTools`).

*Outcome for the research agent.* Neither provider satisfies all three needs unaided. The web gaps are the fixable ones: custom tools, MCP tools and the tools that your workers run function on any provider, so a custom tool or MCP server can supply web access. That favors `bedrock` when speed is the priority and the model is served fast there, and `vertex` when `web_search` matters more than fast mode.